A user who says "I just connected" or asks "what can I do" is looking for orientation, as is one who wants to get started, wonders where to start, or asks which skills are available. The NetSuite SuiteSkills plugin in the Claude marketplace includes a skill for those requests, covering orientation to SuiteSkills or to a connected NetSuite. Its name is `netsuite-suiteskills-onboarding`.